The Projected total shown in Organization settings > Billing for a Claude Team plan does not include tax, so it will be lower than the total on the invoice. The tax that appears on the invoice is calculated from the organization's billing address. Both points apply to Team plans purchased directly on the web.